**Q: How do I delete a custom connector I added to Claude?**

The option is called "Remove," and it sits in the connector's menu. For your own custom connector (a connection from Claude to a remote MCP server):

1. Go to your connectors.
2. Locate the "Connectors" section.
3. Select the connector and open its three-dot menu.
4. Select "Remove."
5. Follow the prompts.

A connector that belongs to a Team or Enterprise organization is handled differently. Owners and Primary Owners can remove it for everyone in Organization settings > Connectors, and on Enterprise plans so can people with a custom role that includes Manage access to Libraries. To switch a connector off for just one conversation, use its toggle under the chat's "+" button, then "Connectors."